A field team that needs a form for gathering data, or an analyst who needs a PDF or Excel report, can ask Claude to produce it in GIS Cloud. The same route lets Claude bring files into PostGIS tables and look after tables, datasources and bookmarks. Forms of this kind are GIS Cloud's Mobile Data Collection forms, and the component that gives Claude all of these abilities is the GIS Cloud MCP server from the Claude marketplace.